The infrastructure team at a train-simulator studio prefers to fold Access Transparency verification into a service it already maintains instead of scheduling Anthropic's `axt-verify` binary. That is a supported route for Claude Platform's transparency log (beta), which follows the open C2SP tlog-tiles format. Use a tlog-tiles library that supports ECDSA note keys, and implement the documented verification checklist in order:

1. Fetch the verifier key set and keep supported keys whose self-computed fingerprints are published.
2. Establish the latest checkpoint (the signed log summary).
3. Compare its origin line with the origin you derived.
4. Verify its signatures.
5. Prove append-only growth from your saved checkpoint.
6. Prove each event is included.
7. Re-check events seen before.
8. Save the checkpoint and event records.

Your verifier also needs each new leaf version's fields and rebuild rule before your log starts writing that version.